`Cargo.toml` for the Rust weather server in the Model Context Protocol (MCP) tutorial sets `edition = "2024"`. Next to `rmcp`, the MCP SDK for Rust, it lists five more crates: `tokio`, `reqwest`, `serde`, `serde_json` and `anyhow`. The complete file reads:

```toml
[package]
name = "weather"
version = "0.1.0"
edition = "2024"

[dependencies]
rmcp = { version = "3.4", features = ["server", "macros", "transport-io"] }
tokio = { version = "1.53", features = ["full"] }
reqwest = { version = "0.13", features = ["json"] }
serde = { version = "1.0", features = ["derive"] }
serde_json = "1.0"
anyhow = "1.0"
```